A newly promoted head nurse has to overhaul how her clinic interviews staff. She wants a short list of ground rules that she can put in front of colleagues before anyone drafts a question.

Anthropic's human-resources plugin, published in the GitHub repository anthropics/knowledge-work-plugins, contains such a list in its interview-prep skill, which has Claude create structured interview plans. The skill sets out five interview design principles. Interviews should be structured, competency-based, evidence-based, run by a diverse panel, and scored. The skill's purpose is to evaluate candidates consistently and fairly.

In practice, the head nurse would ask every candidate for a role the same questions, map those questions to specific skills and behaviors, use behavioral and situational questions, seat several perspectives on the panel, and rate the candidates with rubrics.